Pipes and variables won't work in the command that supplies a host for a Claude Desktop SSH connection, because Desktop doesn't treat the string as shell syntax. It expects a program followed by its arguments, with the program's full path first on Windows. That string is the `command` field, required alongside `id` and `name`, while `sshIdentityFile` and `startDirectory` may be left out. The objects form the array under `sshHostCommands`, with `acme-dev create` as a placeholder for your tool:

```json
{"sshHostCommands": [{"id": "devbox", "name": "Dev box", "command": "acme-dev create"}]}
```

Minimum versions are Desktop v3.6556.0 on macOS or Linux and v4.16336.0 on Windows, signed in with a Claude account.